**The `agent` object in a Managed Agents session**

`agent` is a field of the session returned by the Claude API's beta Get Session endpoint, and it embeds the configuration of the session's agent. It has `type: "agent"`, an `id` such as `agent_011CZkYpogX7uDKUyvBTophP`, and a `version`. Its remaining fields are `name`, `description`, `system`, `model`, `tools`, `skills`, `mcp_servers`, `execution_identity` (such as `{"type": "service_account"}`) and `multiagent`, which is `null` in the example.